**Q: One of my Claude Code teammates finished and isn't running anymore. If Claude needs it again, is it gone, and does everything have to be explained from scratch?**

An in-process teammate, the kind you select in the agent panel, can come back. When Claude messages an in-process teammate that is no longer running, Claude Code brings it back in the same session. The teammate receives any conversation that was saved for it, and the new message becomes its next prompt. This describes what happens within one session. Exiting a session and resuming it is a different case, and agent teams, which are experimental and enabled with `CLAUDE_CODE_EXPERIMENTAL_AGENT_TEAMS=1`, have known limitations around session resumption.